**How to replace an organization webhook endpoint's signing secret with the Claude API**

An organization webhook endpoint in the Claude API has a signing secret, and the beta organization Webhooks API offers a dedicated operation for replacing it. Regenerating the secret is one of six operations under `/v1/organizations/webhooks`; the other five are create, list, get, update and delete. In the paths below, `{webhook_endpoint_id}` stands for the ID of the endpoint in question.

1. **Confirm the target.** Retrieve the endpoint by its ID to check that it is the one you mean to change:

   ```
   GET /v1/organizations/webhooks/{webhook_endpoint_id}
   ```

2. **Prepare for an instant switch.** The old secret stops working immediately when it is replaced, so be ready to put the new one to use before you send the request.

3. **Regenerate the secret.** Send a `POST` to the endpoint's path with `/regenerate_signing_secret` appended:

   ```
   POST /v1/organizations/webhooks/{webhook_endpoint_id}/regenerate_signing_secret
   ```

4. **Save the new secret from the response.** The new secret is returned only in this response. Retrieving the endpoint afterwards with the `GET` request from step 1 will not show it to you again.

5. **Swap it in.** Replace the old secret with the new one wherever the old one was in use, since the old value no longer works.